**Q: A colleague claims the only grader risk in an eval is being too generous, so we should make ours as strict as possible. True for a Claude API app?**

No, graders go wrong in both directions. Exact-match and substring graders lean toward rigidity: they reject answers that are correct but formatted differently from the reference. Fix that by normalising both the output and the expected value before comparing, or by accepting a small set of equivalent forms. Test-based graders carry the opposite risk, since thin tests can let wrong answers through. To find out whether yours do, write an answer that looks plausible but is deliberately wrong, run it through the tests, and confirm that it fails. If it passes, the tests need to be more thorough.